`user.interrupt` has no place in the `initial_events` of a Claude Managed Agents (beta) session, because that list is sent at creation, when there is no agent turn to stop. The absence of a turn also rules out the three events that respond to one: `user.tool_confirmation`, `user.tool_result` and `user.custom_tool_result`. What remains acceptable for seeding a session is `user.message` and `user.define_outcome`.